A search for `activity_id` `3` (Update) among Open Cybersecurity Schema Framework (OCSF) 1.6.0 attestation events matches two kinds of Anthropic Compliance API `org_security_control_attestation_updated` activity: those with the action `changed` and those with the action `renewed`. Both also share `type_uid` `300403`. So that the original word survives the conversion, your pipeline keeps an exact copy of the activity's `action` on each attestation event, in `unmapped.action`.